Two models power a crossword app: Claude Sonnet 4.5 writes the clues, and Claude Opus 4.5 checks finished grids. In early December 2026, clue writing fails on every call while grid checking still answers, and the developer wonders why only half the pipeline broke.

The two models were at different points in their lifecycle on the Claude API. Claude Sonnet 4.5 was retired on November 30, 2026, after which requests to it returned an error. The recommended upgrade is Claude Sonnet 5.5. Claude Opus 4.5 had only been deprecated, a week earlier on November 23, 2026, with retirement scheduled for January 22, 2027, and Claude Opus 5.5 named as the migration target.

The clue writer needs Claude Sonnet 5.5 immediately, and the grid checker needs Claude Opus 5.5 before January 22. These dates are for the Claude API; Model deprecations lists the dates for other platforms.